**I assumed the `anthropic` library would create the embeddings in the Claude MongoDB RAG tutorial. Why is `voyageai` in the install list?**

In that notebook the embeddings come from VoyageAI. The Claude Cookbook tutorial "How to build a RAG system using Claude and MongoDB" (March 6, 2024) describes `voyageai` as the official Python client library for accessing VoyageAI's suite of embedding models. The `anthropic` package is there for Claude, which generates the answers. You need a separate VoyageAI API key, and the notebook creates the client from a Google Colab secret:

```python
import voyageai
from google.colab import userdata

vo = voyageai.Client(api_key=userdata.get("VOYAGE_API_KEY"))
```

Mind VoyageAI's rate limit: the tutorial caps its demo at 500 documents for that reason.